**How do I hand my whole Claude Code setup to teammates?**

Bundle it as a plugin. Anthropic's June 18, 2026 article on steering Claude Code says that once you have a few customizations working, many of them can be packaged as a plugin to share a coherent setup across teammates or projects. It names four kinds:

- **Skills**, procedural workflows whose full body loads when invoked.
- **Subagents**, isolated assistants for specific side tasks.
- **Hooks**, commands, HTTP endpoints, or LLM prompts that fire on lifecycle events.
- **Output styles**, files that inject instructions into the system prompt.

The article says "many of them," not all. Claude Code has seven methods for instructing Claude, and these four are the ones it lists for bundling.